**Q: Before I approve this for the team: the Draup for Sales connector can't edit or delete anything in our Draup account, correct?**

Correct. Draup's listing in the Claude marketplace states that the Draup for Sales connector is read only. It retrieves Draup data and never changes anything in the user's Draup account. The listing also explains who can see what: "Access follows each user's Draup subscription and permissions." The data that a given seller can pull through the plugin therefore depends on that person's own Draup subscription and the permissions attached to it, and two colleagues with different permissions may not have the same access.